Between client visits, a physical therapist named Tom has little spare time. He has spent months teaching an AI assistant how he works, and he wonders whether moving to Claude would cost him both an afternoon and all that effort.

Anthropic pitches Claude's memory import to people in his position. The company says the feature imports what matters in under a minute. Its argument is that context built up over months with another AI shouldn't disappear because someone wants to try something new. In Anthropic's words, Claude can import what matters "so your first conversation feels like your hundredth."

The procedure has two steps. Tom pastes the prompt that Anthropic provides into a chat with his current AI provider, then pastes the results into Claude's memory settings so that Claude updates its memory.